Once the Anthropic account team has told you that Anthropic no longer uses your Google Cloud bucket, the remaining job in Enterprise Frontier Safeguards (EFS, in beta) is to withdraw just Anthropic's grants. An acceptable plan has no additions and no changes, and every deletion in it is a `google_storage_bucket_iam_member`. The variables must match those of your most recent apply. The command is a targeted `terraform destroy`, shown with example values:

```bash
terraform destroy \
  -target=google_storage_bucket_iam_member.object \
  -target=google_storage_bucket_iam_member.list \
  -target=google_storage_bucket_iam_member.bucket \
  -target=google_storage_bucket_iam_member.review_object \
  -target=google_storage_bucket_iam_member.review_bucket \
  -var "project_id=acme-claude-storage" \
  -var "project_number=123456789012" \
  -var "organization_id=8a3f2c1e-5b7d-4e9a-a1c6-2f4e8d0b7c35" \
  -var "bucket_name=acme-claude-retention" \
  -var "region=us-east5"
```